A grant-writing assistant has a basic plan whose subscribers get none of the platform's special arrangements with Anthropic. Its developer assumed their traffic could go out with no per-customer identity at all.

On Claude Platform, a customer who isn't eligible for Enterprise Frontier Safeguards (EFS), or who gets neither EFS nor zero data retention (ZDR) from the platform, still needs a user profile. Create one if the customer has none, but leave it unmarked. Each of their requests carries that profile's ID and goes through the workspace without EFS.

One setting needs checking first. If Access Transparency is on for that workspace or for the whole organization, Anthropic can refuse these requests, because an unmarked user profile isn't approved. In that case the developer should ask the Anthropic account team how to serve basic-plan subscribers before sending any of their requests.